Supporting material for a skill is kept beside that skill's `SKILL.md` in the `code-quality` example plugin, which the plugin-structure skill of plugin-dev (anthropics/claude-plugins-official) uses as its standard Claude Code plugin example. A style guide is stored as `references/style-guide.md` under `skills/code-standards/`. Two JavaScript files, `unit-test.js` and `integration-test.js`, are stored in `examples/` under `skills/testing-patterns/`. Both skills get a subdirectory of their own inside `skills/`.